A meeting UUID containing `/` or `//` may need to be double encoded before it is passed as `meetingId`, according to a live-schema note in the Zoom plugin's tool reference. That required string also accepts a numeric meeting number, although a UUID is preferred where available. It identifies the meeting whose summary, recording, whiteboards, Zoom Docs and related artifacts are to be fetched, read-only, under `meeting:read:assets`. The Zoom MCP tool that does this is `get_meeting_assets`.